Sign-in fails on a Claude custom connector for a GitHub MCP toolset or read-only URL if only a client ID was entered, because GitHub won't issue a token without the client secret. Both values go under the **OAuth client** option for your own OAuth client in the **Add custom connector** dialog. They come from a GitHub App you register, with `https://claude.ai/api/mcp/auth_callback` as its callback URL and a generated secret. That App also has to be installed on each account or organization holding the repositories people need, and one of an organization's admins must approve the install there.